A script that sends prompts to Claude over the Claude API can authenticate with a secret value. That value comes from the Claude Console, where you create it if your role allows, and it reaches your program through the `ANTHROPIC_API_KEY` environment variable. For example, `export ANTHROPIC_API_KEY="sk-ant-..."` sets it for the current shell session. Claude Platform calls this secret a Developer API key.